Facing a stack of flags, a supervising attorney notices that the same consultant's name keeps appearing and suspects that one ruling would settle most of them. Step 3 of the privilege-log-review skill, from Anthropic's claude-for-legal litigation-legal plugin, looks for such patterns across the whole privilege log:

- **Repeating issues.** In the skill's example, the same third party appears on 50 entries and one decision resolves 50 flags.
- **Over-designation.** Everything is designated without differentiation.
- **Under-description.** Descriptions are so vague that a court would order in camera review, meaning the judge inspects the documents privately.

The skill tells Claude to surface over-designation, but the call to narrow the log is the attorney's. The reason given is that under-designation waives privilege while over-designation is correctable. Findings appear under "Pattern observations" in the review output.